A subtitle-translation service runs asynchronous Python workers that call Claude through Amazon Bedrock. Nobody ever set an AWS region in the worker containers, and one helper fetches raw responses before parsing them. The developer is planning an SDK upgrade and wants to know what will break.

Two changes in version 1.0 of the Anthropic Python SDK, released August 20, 2026, apply. First, `AnthropicBedrock` began raising an error when no AWS region is configured. Earlier versions defaulted to `us-east-1`, so workers that silently relied on that default need a region configured explicitly, and `us-east-1` keeps the old destination.

Second, on the async client, results from `.with_raw_response` began to need an awaited parse:

```python
parsed = await response.parse()
```

Here `response` is the object that the `.with_raw_response` call returned. The developer adds `await` at each such parse in async code before deploying v1.0.